**What issuer string do I hardcode for Claude sign-in callbacks? I assumed `https://auth.claude.com`.**

That host sends the redirect, but it isn't the issuer. The `iss` query parameter on a Sign in with Claude callback (the feature is a Beta Service) names the sign-in's issuer, and the only acceptable value is `https://identity.anthropic.com/users`. In the raw URL it appears percent-encoded, as `iss=https%3A%2F%2Fidentity.anthropic.com%2Fusers`, so compare after URL decoding and require an exact match. A Python check against the decoded query parameters looks like this:

```python
if params.get("iss") != "https://identity.anthropic.com/users":
    raise ValueError("iss does not match")  # redirect to your error page
```

Run it after the `state` check and before looking for `error`. Using `.get` means that an absent `iss` fails too, which is the required behavior.